**What context size does Claude Desktop assume for `us.anthropic.claude-opus-4-6-v1`, or for a gateway alias it's never heard of?**

It assumes 200K tokens in both cases, under these conditions. In Claude Desktop on third-party (3P), on any provider, a chat, task, or Code session on an `inferenceModels` entry without `supports1m` (the field that adds a 1M picker entry) assumes a 200K-token window when the ID is for a model without a native 1M context window, such as `us.anthropic.claude-opus-4-6-v1`. The same size applies to an unrecognized ID, such as a gateway routing alias, whose entry doesn't set `behavesAs`, the field that names the Claude model behind the ID.

If your deployment accepts 1M-token requests for the model, you can set a larger context window for it.